**Guide: reading a shift in Claude Enterprise Analytics API figures after Nov 20, 2026**

On Nov 20, 2026, Anthropic announced a gradual change to the way the Claude Enterprise Analytics API counts a chat in Chat and Cowork unified as a session. An admin who sees a figure move around that date can check it against what Anthropic said to expect.

**If session or message counts went up or down:** Anthropic said both counts can rise or fall because of the change, so movement in either direction is consistent with it.

**If the chat count in user activity rose:** that is also an effect Anthropic named. For this count, the direction it stated was a possible rise.

**If a different count changed:** Anthropic said that other counts can change too. It pointed readers to the release note, which is the place to check each field that changes.

**If skill spend looks lower:** consider who made the skill. Anthropic said the API can leave out some spend for skills it didn't make, which means some reported skill spend figures can come in lower.

**If you want older activity restated under the new rule:** the API doesn't do that. Earlier activity isn't recounted.

**If you want to know which rule counted a specific chat:** the API doesn't give that information. It doesn't indicate whether the old or the new rule produced a chat's count.